**Briefing: what /vendor-ai-review draws from the cold-start interview**

*Subject:* the ai-governance-legal plugin in Anthropic's claude-for-legal repository, and how its setup skill, cold-start-interview, prepares for reviews of vendor AI agreements.

**Signed terms.** When a company shares its vendor AI agreements, the skill instructs Claude to map them vendor by vendor. The map records data use terms, liability positions, auditability commitments and any AI-specific provisions. Wherever these fall short of what the company said it requires, Claude flags the gap.

**When no documents exist.** A team with no seed documents (the existing materials that the interview asks to read) is told that vendor positions are one of the two most important things to settle first, so that the next agreement to arrive can be reviewed. Use case red lines are the other, because the triage skill depends on them to work correctly. The skill has Claude offer to build both from scratch in the next 20 minutes.

**Who signs off.** In Part 4, Claude asks who receives a matter that needs a more senior person. A vendor AI agreement with training-on-data or liability issues is the first example given. The others are an AI use case outside the registry, a regulatory gap needing a decision, and a call above the user's authority. An acceptable reply is a person's name, a role such as the GC or Chief Privacy Officer, or "I decide myself."

**How the reply is used.** It feeds the routing logic of every skill. Before /vendor-ai-review tells a user to hand something up, it checks the escalation matrix, the record of who decides what, and /use-case-triage and /reg-gap-analysis do the same. The result determines whether the plugin says "you can handle this" or "loop in [X]."